Claude Opus 4.8 marks a dividing line for one cleanup task in a Claude Opus 5.6 migration. Projects starting from Claude Opus 4.8, 5 or 5.5, or from Claude Sonnet 5, 5.5 or 5.6, don't have it listed. Projects on Claude Opus 4.7, 4.6, 4.5 or 4.1 do: go through the requests and strip out whatever beta headers `claude-opus-5-6` has no need for.